"Can't you just ballpark what the company owes on top of wages?" asks the owner of a dog grooming salon. She is deciding how much to move into her checking account and would like a rough number for the business's share of payroll taxes.

The payroll-prep skill in Anthropic's Small Business plugin rules out that guess. On its run sheet, the document an owner reviews before approving payroll, employer taxes appear only when the payroll provider supplies them. The instruction to Claude is direct: "Never estimate the tax figure." The skill explains that an owner who plans cash around an estimated tax number is being misled by a number that looks precise. For the salon owner, a tax figure on the sheet always comes from her payroll provider, and without a connected provider the total is labeled gross wages only.